# Design note: what the three Claude Tag scopes do and don't describe

Admins configure Claude Tag, which brings Claude into Slack, at `claude.ai/admin-settings/claude-tag`. On the **Channels** tab under **Claude's access** there is a page for each scope, meaning each level at which a bundle of access can apply. The **Slack** page reaches all connected workspaces and channels. A workspace's page reaches the channels in that one workspace. A channel's page reaches a single channel, whether public or private.

Direct messages and memory follow rules of their own, and the three-level picture doesn't predict them.

**Direct messages.** The outcome depends on the kind of DM and on the sender:

- A one-to-one DM from a member who has connected a Claude account runs under that member's own claude.ai account.
- If the member hasn't connected a Claude account, the DM reaches bundles.
- A group DM draws on two scopes, taking the bundles on the workspace's page and those on the **Slack** page.

**Memory.** Bundles have a top level that spans all connected workspaces, and memory has none, because Claude Tag keeps no organization-wide memory. Notes are kept per channel, with some sharing inside a workspace:

- Every channel has its own notes.
- Workspace notes saved from public channels are read across that workspace.
- A private channel reads the workspace notes, while its writes go only to its own store.

So a workspace note saved from a public channel is available in a private channel of the same workspace, and a note written in the private channel stays in that channel's store.